**"Create your agent" in Act 1 of the Research Desk workshop**

"Create your agent" is a button on the Setup tab of Anthropic's Research Desk workshop app, clicked during Act 1 ("Say hello", 15 minutes). It creates two Claude Managed Agents resources. One is an Environment, a managed cloud container template with `edgartools` preinstalled and networking limited to SEC and package hosts. The other is the head of research, an Agent that at this stage is nothing but a system prompt, `prompts/head_hello_system.md`. That same agent id keeps being upgraded for the rest of the workshop.